`"system": None` in a Python `agent_with_overrides` dictionary clears the system prompt for one Claude Managed Agents session, because `None` is Python's form of the `null` that clears a field. Combined with a `model` value, it runs the session on `claude-opus-5-6` with no system prompt:

```python
session = client.beta.sessions.create(
    agent={
        "type": "agent_with_overrides",
        "id": agent.id,
        "model": "claude-opus-5-6",
        "system": None,
    },
    environment_id=environment_id,
)
```

Leaving the `system` key out would have a different result, since the session would then inherit the agent's prompt. The stored agent is not modified by this call.